A developer at a data-journalism outlet locked her agent server's outbound traffic down to a short list of hosts. Then she noticed that the agent, while cleaning a spreadsheet, ran a shell command that downloaded a package from a host that wasn't on her list.

In self-hosted Claude Managed Agents, the list of destinations that the server connects to covers only the server. Shell and file tools run through workers, the programs that take work from the server and execute those tools in sandboxes. A worker has whatever network access the operator allows the container, VM, or other sandbox that it runs in. Every command that an agent runs through the worker has that same access.

The fix belongs on the sandbox. She sets the network access of the worker's container or VM to what the agent's commands should reach, as a separate step from the server's rules.